Before any excerpt of a client review prep document is shared with a client, it should be run through `/compliance`, because the document itself is for internal use. That instruction is the footer of the pre-meeting template in Anthropic's Claude for Financial Advisors plugin. Directly above it sits a draft table of follow-ups, to be confirmed in the meeting, recording a number, action, owner and due date for each. The template titles this table Action Items.